**Forms of the `reuse` key in Claude Approvals**

On a rule in `.claude/approvals.yml`, `reuse` controls what still counts after a push changes the diff. It has four forms:

| Form | What it can keep |
| :- | :- |
| `seats: <condition>` | People's approvals |
| `<classifier>: <condition>` | The earlier answer from that classifier |
| `reuse: <condition>` | People's approvals, plus earlier answers from classifiers that the rule reads or lists under `advisory` |
| `false` | Nothing, once a push changes one of the rule's files |

Even with `false`, some approvals and answers can still count, as they can with no `reuse` key at all. Inside an override, `reuse: unset` removes the rule's value.